A computing lecturer is preparing a class on autonomous coding agents. A student has asked about the approach named after a cartoon character, and the lecturer wants an accurate account of the idea and its origin.

The approach is Ralph Loop, a development methodology based on continuous AI agent loops, which Anthropic packages as the Ralph Loop plugin for Claude Code. Geoffrey Huntley describes it in five words: "Ralph is a Bash loop". The loop is a simple `while true` that repeatedly feeds an AI agent a prompt file, so the agent improves its work iteratively until the work is complete.

The name comes from the Ralph Wiggum coding technique, which inspired the method and is itself named after the character from The Simpsons. The plugin's README says the technique embodies a philosophy of persistent iteration despite setbacks.